**Message handlers in the `virtual-agent/ios` integration model**

The `virtual-agent/ios` skill of the partner-built Zoom plugin, kept in Anthropic's knowledge-work-plugins repository, sets out an integration model for Zoom Virtual Agent on iOS. One step in that model is registering message handlers. The app, which hosts the campaign in a `WKWebView`, registers them for three flows: exit, common and handoff. The skill's wording is "Register message handlers for exit/common/handoff flows."